**How users discover approved MCP servers**

Users who want to browse approved MCP servers and install one from inside Claude Code can do so with `/plugin`, provided an administrator has distributed those servers as plugins through a managed plugin marketplace. A simpler alternative is a page, on an internal wiki for example, that holds the approved servers and their `claude mcp add` commands. The approved-catalog pattern relies on sharing of this kind because Claude Code includes no browsable MCP server registry.